**Q: We have service accounts spread across several workspaces. Is there a log that shows when one joins a workspace, leaves it, or gets a different role there?**

Yes. The Claude Compliance API activity feed, `GET /v1/compliance/activities`, covers a service account's workspace membership with three activity types:

- `platform_service_account_workspace_member_added`: the service account became a member of a workspace.
- `platform_service_account_workspace_member_removed`: it was removed from a workspace.
- `platform_service_account_workspace_member_updated`: its role in the workspace was updated.

All three carry `service_account_id` and `workspace_id`, so you can match records by account and workspace to rebuild a membership history. Select a type with the `activity_types[]` query parameter:

```
GET /v1/compliance/activities?activity_types[]=platform_service_account_workspace_member_removed
```

A page can hold fewer than `limit` activities while `has_more` is `true`, so keep paging until `has_more` is `false`.